For a HIPAA-ready Enterprise plan, the rules on Security posture attestations in claude.ai differ by part. The fields, such as the security control and its value, are stored. The comment, a written answer saved with the attestation, usually cannot be saved, but any comment that was saved is stored. A data-handling setting that blocks comments continues to apply when the organization also uses customer-managed encryption keys (CMEK) or zero data retention (ZDR) for Claude Code.